**My pull request touches files under three different Claude Approvals rules. One says Claude approves, another says Claude comments. Which wins?**

The strictest one. Claude Approvals produces a single verdict for the pull request by taking the strictest of the verdicts that apply across all changed files. The ranking is `blocks` above `comments`, and `comments` above `approves`, so in your case Claude comments rather than approves.

The `seats` requirements, which say how many people must approve, don't cancel each other out: each rule's requirement has to be met. That doesn't always mean more reviewers, because one person can count in several rules. If the rules set different `max_age` values, results expire at the shortest of them.